**Output that quotes text the developer never wrote**

A reply from Claude Sonnet 5.6 might cite how quickly the model writes, or restate a line about its speed that appears nowhere in the application's prompts. This can happen even for requests that carry no system prompt. Searching for a parameter to suppress the line's origin won't help, because none exists. The text comes from a short note on approximate writing speed that the API itself adds to the system prompt.